**Shorter waits in a coding assistant on Google Cloud**

Users of an in-browser code editor like the refactors that Claude Opus 5.6 writes but complain about watching them appear slowly. The developer, whose team reaches Claude through Google Cloud, has considered dropping to another model and would rather pay more to keep this one.

Fast mode serves that goal by giving faster output at premium pricing. On December 21, 2026, Anthropic launched it for Claude Opus 5.6 on both Claude Models on Google Cloud (Anthropic managed) and Claude Models on Google Cloud (Google managed). The setting is the same on both:

```
speed: "fast"
```

On the Google managed offering, it goes on a Messages API request, and Google Cloud sets the prices. A team using that offering should look up Google Cloud's prices before turning fast mode on for the editor's refactor requests.